To reach Claude from a shell with curl, put the API key in an `Authorization` header as a bearer token, declare the body as JSON and state the API version. In Anthropic's beta example of the Messages API, those needs are met by the lines below, together with `--max-time 600`. The request is a POST to the Create a Message endpoint, `https://api.anthropic.com/v1/messages`.

```bash
-H "Authorization: Bearer $ANTHROPIC_API_KEY" \
-H 'Content-Type: application/json' \
-H 'anthropic-version: 2026-10-21' \
--max-time 600
```